Presien, a physical AI company working in construction and mining safety, judged candidate models mainly on two things. According to Anthropic's case study, the first was reasoning quality across complex, multi-source data. The second was reliability in multi-step agentic workflows, meaning sequences of actions that the team could trust and could explain to its enterprise customers.